A plant set up with Claude for Manufacturing needs one place in its profile that says which ERP record types exist, which subsidiary, locations and parts belong to it, where the part revision lives, which cost fields to read, where production work orders come from, which system is the source of truth, and when an RFQ goes stale. Those nine answers are the lines of the `### ERP scope` section. A filled-in sample with made-up subsidiary, location, name and date values ends `erp-scope.md`, the ERP scope reference of the plugin's `onboarding` skill.